Anthropic's Code Modernization Playbook draws on the Harvard Business Review when making its financial case for modernizing legacy code. It reports the Harvard Business Review as arguing that modern architectures increase company valuations by reducing technical risks. The playbook pairs this argument with a Deloitte study on market value, using both to support its view that code modernization can lead to financial gains.